**My Compliance API backfill quits when a page has under 100 activities, and I suspect it's ending early. What's the right stop condition?**

Stop when `has_more` is `false`. A page from the Activity Feed can hold fewer than `limit` activities while more remain. Pass each response's `last_id` back as `after_id` to reach older activities, as in this pseudocode:

```text
cursor = stored_cursor
loop:
  if cursor is not null:
    page = GET /v1/compliance/activities?after_id={cursor}&limit=100
  else:
    page = GET /v1/compliance/activities?limit=100
  store(page.data)
  if page.last_id is not null:
    cursor = page.last_id
  if not page.has_more: break
persist(cursor)
```

With no stored cursor, the first request omits `after_id`. The null check keeps the previous cursor when `last_id` is null. Persist the cursor after the loop ends, once every page it covers has been stored.